Converting a normal Claude Tag Bundle into the on-call Bundle, or reversing that conversion, is refused as a manual change under Claude Tag read-only mode. Attaching, detaching, and deleting are handled more loosely for two Bundles: people may do all three no matter where the Bundle is attached, provided it is the on-call Bundle or a channel's own Bundle. Read-only mode accompanies the Claude Tag API, a beta for Claude Enterprise organizations alone.